**I want drawing tools, some fields hidden from the support agent, and a way for the agent to work the customer's page. Which Zoom Cobrowse SDK init options cover those?**

The zoom-cobrowse-sdk skill, part of the partner-built Zoom plugin in anthropics/knowledge-work-plugins, maps each feature to initialization settings. Annotation tools, such as drawing and highlighting, correspond to two settings: `allowAgentAnnotation` and `allowCustomerAnnotation`. Hiding sensitive data from agents, which the skill calls privacy masking, corresponds to `piiMask`. Letting agents control the customer's page is called remote assist and corresponds to `remoteAssist`; the skill describes that feature as the agent being able to scroll the customer's page. All four settings are covered in `references/settings-reference.md`, and each feature has an example: `examples/annotations.md`, `examples/privacy-masking.md` and `examples/remote-assist.md`.